# Reference card: client-wide and per-request settings in the Anthropic Python SDK

Three transport settings can be fixed once on the `Anthropic` client or changed for a single Claude API call.

| Setting | Default | Whole client | One request |
| --- | --- | --- | --- |
| Retries | 2 | `Anthropic(max_retries=0)` | `client.with_options(max_retries=5)` |
| Timeout | 10 minutes (non-streaming) | `Anthropic(timeout=20.0)` | `client.with_options(timeout=5.0)` |
| `anthropic-version` header | API version for the SDK's major version | `default_headers={...}` | `extra_headers={...}` |

**Retries.** A value of `0` switches automatic retrying off. After `with_options(...)`, chain the call as usual, for example `.messages.create(...)`.

**Timeout.** A float is read as seconds. An `httpx2.Timeout` object gives finer control:

```python
import httpx2
from anthropic import Anthropic

client = Anthropic(
    timeout=httpx2.Timeout(60.0, read=5.0, write=10.0, connect=2.0),
)
```

Streams have their own default: once started, a stream fails if 5 minutes pass with no data. Change this by passing `timeout` to `with_options()` on the streaming request, with `None` meaning no limit. Setting `timeout` on the client reaches further, because it changes the limit for non-streaming requests too.

**Version header.** The SDK sends `anthropic-version` automatically. The two override forms look like this:

```python
client = Anthropic(
    default_headers={"anthropic-version": "My-Custom-Value"},
)

client.messages.with_raw_response.create(
    max_tokens=1024,
    messages=[{"role": "user", "content": "Hello, Claude"}],
    model="claude-opus-5-6",
    extra_headers={"anthropic-version": "My-Custom-Value"},
)
```

Be cautious here: replacing default headers might lead to incorrect types and other unexpected or undefined behavior in the SDK.